Sofia runs an event-planning server whose code assumes the model asks for one lookup per turn. A reply then arrives requesting two venue checks together, and she wonders whether it is malformed.

It is allowed. In Model Context Protocol (MCP) sampling, where a server requests generations through the client, a model may make several tool use requests in parallel by returning an array of `ToolUseContent` blocks. The major provider APIs support this. Claude's API supports parallel tool use natively, Gemini's supports parallel function calls natively, and OpenAI's supports parallel tool calls, which can be disabled there with `parallel_tool_calls: false`. Sofia updates her code to loop over the array and return a result for every tool use in the next user message.

Since protocol version 2026-07-28, sampling is deprecated. New implementations SHOULD NOT adopt it, and existing ones SHOULD migrate to integrating directly with LLM provider APIs.